**How many tokens did a Claude dream use?**

Token consumption of a dream, an asynchronous Claude API job that reorganizes a memory store, is visible by fetching it with `GET /v1/dreams/{dream_id}`. The response gives four counts. Two of them are `input_tokens` and `output_tokens`, and the two cache-related ones are `cache_creation_input_tokens` and `cache_read_input_tokens`. All four sit inside the `usage` object of the returned `BetaDream`, which belongs to the research-preview Dreams API.